The "Export" button in Claude Motion downloads an animation: click it and choose MP4. Although the animation plays like a short video, Claude builds it as code inside an artifact, and exporting is the step that produces a downloaded MP4 file. Claude Motion is available in beta on Team and Enterprise plans.